**Q: API call to retire an MCP tunnel on Anthropic's side?**

The operation is called archiving. For MCP Tunnels, the private beta that connects Claude to MCP servers in a private network, send a POST to the tunnel's `/archive` path in the Tunnels API. Generate a fresh API token for this step and revoke it when you are finished.

```shell
read -rs API_TOKEN && export API_TOKEN

curl -X POST "https://api.anthropic.com/v1/tunnels/${TUNNEL_ID}/archive" \
  -H "Authorization: Bearer $API_TOKEN" \
  -H "anthropic-version: 2023-06-01" \
  -H "anthropic-beta: mcp-tunnels-2026-02-24"
```

`read -rs` hides the token as you paste it. During a teardown, this call comes after the deployment is stopped and before the stored credentials are removed. It is also one of the steps in responding to a suspected breach.